**Code review: prompt and tools for a claims agent on the Claude API (Python)**

The change under review contains this system prompt and tool function:

```python
SYSTEM = POLICY_MANUAL + """
You have these tools:
- get_all_policies: returns every policy on file.
""" + INSTRUCTIONS_FROM_PREVIOUS_MODEL

def get_all_policies():
    ...
```

**1. Delete the tool recap.** The "You have these tools" block repeats what Claude already receives, because tool schemas render into the request. The prose copy only makes the prompt prefix longer.

**2. Narrow the tool.** `get_all_policies()` dumps every record into context when one claim needs one policy. Replace it with an accessor, and give any listing tool parameters that bound its output:

```python
def get_policy(claim_id):
    ...

def list_policies(limit, fields, date_range):
    ...
```

**3. Audit the inherited instructions.** `INSTRUCTIONS_FROM_PREVIOUS_MODEL` was carried over unreviewed from an older Claude model, and such text leads a newer model to over-work. In Anthropic's support-desk evaluation, unaudited prompts cost noticeably more per ticket on the newer model while accuracy stayed the same. The audited versions were cheaper, and in one migration they were also more accurate. Skipping the audit would be reasonable only for a small, recently audited prompt surface, which this is not.

**4. Measure before moving `POLICY_MANUAL`.** Putting the manual behind a tool or skill would let Claude retrieve sections on demand. Leave it inline if most claims draw on most of the manual, since a document inside the cached prompt prefix costs little. Also leave it inline if the eval starts missing cases that depend on a rule the model has to search for.

All four items edit `system` or `tools`, so roll them out to new conversations where the harness allows it; a conversation already in flight pays for a restarted prompt cache.